**Q: Any tips for running Claude Skills efficiently?**

The Claude Skills Cookbook gives four performance tips.

The first is to use progressive disclosure: Skills load in stages, which minimizes token usage. The second is to batch operations, meaning that you process multiple files in a single conversation. The third, skill composition, is to combine multiple skills when a workflow is complex. The fourth, which the cookbook labels "Cache Reuse", is to use container IDs to reuse skills that have already been loaded.

The cookbook also lists token optimization strategies among the topics of its second notebook, `02_skills_financial_applications.ipynb`, which works with financial data.